**`debug` and `debugFile` options**

`debug` and `debugFile` control debugging output for `query()` in the TypeScript Agent SDK. `debug` is a boolean, `false` by default, and `true` enables debug mode for the Claude Code process. `debugFile` is a string, `undefined` by default, that writes debug logs to a specific file path. Setting `debugFile` implicitly enables debug mode.

```typescript
options: { debugFile: "/path/to/debug.log" }
```